SEP-1024, the Model Context Protocol (MCP) proposal created on 2025-07-22, points to two clients that had already dealt with the risk of commands running without review during one-click local server setup. Visual Studio Code addressed it by implementing consent dialogs. Cursor is cited as similarly supporting a consent dialog for one-click local MCP server installation. These references describe the clients as SEP-1024 recorded them, since the proposal is preserved as a historical record.